# How to Get Started with the Claude Managed Agents Beta

Claude Managed Agents, Anthropic's managed harness for long-running and asynchronous agent work, is in beta. You do not have to apply to join the beta in order to use it with cloud sandboxes (managed by Anthropic) or self-hosted sandboxes (run on your own infrastructure). You do need three things in place.

**Step 1: Obtain credentials.** Use credentials for the Claude API, or credentials for a cloud platform that offers Managed Agents. Besides the Claude API, the beta is offered on Amazon Bedrock, Claude Platform on AWS, and Claude Models on Google Cloud (Anthropic managed). Some features and session behavior on those three platforms differ from the Claude API.

**Step 2: Check your organization's settings.** For cloud or self-hosted sandboxes, the organization must not have HIPAA readiness enabled.

**Step 3: Send the beta header.** A beta header opens access to experimental features before they become part of the standard API. Every request to a Managed Agents endpoint needs one. How you supply it depends on your client:

- The SDK adds it for you.
- The `ant` CLI also adds it for you.
- In raw HTTP requests, you add it yourself.

The header line for raw HTTP is:

```http
anthropic-beta: managed-agents-2026-04-01
```

Put this line on each request, not only on the first one. One caveat applies: when the documentation page for the particular feature you are calling gives other header instructions, follow that page in place of this general rule.